**Q: I need to project next quarter's marketing numbers without building a statistical model. Which simple methods does Anthropic's marketing plugin suggest?**

Its performance-report skill describes five simple forecasting approaches. Linear projection extends the current trend line forward and suits stable metrics. A moving average smooths out noise by averaging the last 3-6 periods. Year-over-year comparison takes last year's pattern as the baseline and adjusts it for growth rate. Funnel math forecasts outputs from inputs: generating X leads at Y conversion rate yields Z customers. Scenario modeling produces three projections, for the best case, the expected case and the worst case.